**Q: So I want to build a Claude Code plugin that talks to PostgreSQL, and I'd like it to clean up its connections too. Which parts of the plugin-dev toolkit would I lean on?**

The plugin-dev README has a database-plugin use case that combines three skills, each reached by asking a question:

1. "What's the structure for a plugin with MCP integration?" The plugin-structure skill provides the layout.
2. "How do I configure an stdio MCP server for PostgreSQL?" The mcp-integration skill, which covers Model Context Protocol (MCP) servers, shows the configuration.
3. "Add a Stop hook to ensure connections close properly." The hook-development skill provides the pattern. Stop is one of the hook events that this skill covers.

The order runs from layout to server configuration to the hook.